**Timeline: Dispatch and computer use from Anthropic**

*First, Dispatch.* Anthropic released Dispatch as a new feature in Claude Cowork. It gave a user one continuous conversation with Claude from a phone or a desktop. A person could assign a task on the phone, turn to something else, and later open the finished work on the computer.

*The following week, computer use.* In an article titled "Put Claude to work on your computer", Anthropic announced computer use in Claude Cowork and Claude Code, a capability that lets Claude point, click, and navigate the screen to complete tasks. By then Dispatch was also available in Claude Code. The capability arrived as a research preview. Anthropic explained that it was sharing it early because it wanted to learn where it works and where it falls short, as it had done with Claude Cowork.

*The two together.* Anthropic said at the time that computer use made Dispatch more helpful, because Claude could use the computer on the user's behalf while the user was away. It offered three examples:

- creating a morning briefing while the user is on the train
- making changes in an IDE (a developer's coding environment), running tests, and putting up a PR (pull request)
- keeping a 3D printing project moving according to the initial plan

*December 11, 2026.* An update from Anthropic stated that Dispatch in Claude Cowork was now retired. The same update said that Claude Cowork can now run in the cloud, which lets users start tasks and check on them from web, desktop, or mobile.